**Q: Does Anthropic hang on to recordings of my voice when I talk to Claude?**

Not by default. In Claude's voice mode, what you say is converted to text, the recording is deleted, and the transcript goes into your chat history the same way a typed chat would. Your conversation is saved, in other words, but as text and without the audio.

The exception is one that you choose yourself. On the Free, Pro, Max, and Ultra plans, you have the option to share your voice recordings with Anthropic to help improve voice mode and dictation (the feature that turns speech into a typed prompt). Unless you make that choice, the audio isn't kept.